An aquarium-care chat walks hobbyists through setting up a first tank over many messages. Its developer already flags the newest turn for reuse on each request, but worries that once another message is added, what was saved a turn ago becomes worthless and only the latest save counts.

With prompt caching on the Claude API, those earlier saves keep working. A breakpoint is the position of a `cache_control` marker, set here on each new turn:

```json
messages[-1].content[-1].cache_control = {"type": "ephemeral"}
```

Breakpoints from earlier in the conversation remain valid read points after more turns are appended, so cache hits accrue incrementally as the chat grows. Appending leaves the bytes in front of those points alone. What does invalidate one is a change at or before its position, such as an edit to the hobbyist's first message about tank size.